# Tunnel CA certificates in the Anthropic Terraform provider

The Anthropic Terraform provider, installed from `anthropics/anthropic` and in public beta, manages an Anthropic organization and Claude Managed Agents resources as code. One of its data sources, `anthropic_beta_tunnel_certificate`, represents a CA (certificate authority) certificate attached to a tunnel.

The certificate sets a condition on equipment on your side of the tunnel. The gateway in your network has a server certificate, and that server certificate must chain to the CA certificate attached to the tunnel.

The provider's documentation states a limit on how many such certificates a tunnel can carry: at most two that are not archived. The stated reason for allowing two is replacement. One certificate can take over from the other without a gap.

Three timestamps on the data source describe where a certificate stands in its life, and each is an RFC 3339 datetime string. `created_at` records when the certificate was registered. `expires_at` records when it expires, and is `null` for a certificate that does not expire. `archived_at` records when it was archived, and stays null while the certificate is still in the trusted set. Because the two-certificate limit counts certificates that are not archived, `archived_at` is the timestamp that shows whether a given certificate counts toward it.

Access follows the tunnel itself. The API behind `anthropic_beta_tunnel_certificate` accepts the same credentials and the same organizations as it does for `anthropic_beta_tunnel`.